**Question: I want to skip the chat UI and hit the copilot-kit-ag-ui backend directly. What endpoint kicks off a run, and what do I send?**

Send a `POST` to `/api/copilotkit/agent/financial-assistant/run` with an AG-UI JSON body, the request shape handled by the server's AG-UI adapter. The `verify` skill, a Claude Code skill included with the copilot-kit-ag-ui demo in Anthropic's claude-quickstarts repository, uses this body:

```json
{"threadId":"t1","runId":"r1","messages":[{"id":"m1","role":"user","content":"hi"}],"state":{},"tools":[],"context":[],"forwardedProps":{}}
```

Its top-level fields are `threadId`, `runId`, `messages`, `state`, `tools`, `context` and `forwardedProps`. Each item in `messages` carries an `id`, a `role` and `content`. In this example the last four top-level fields are left empty, as objects for `state` and `forwardedProps` and as arrays for `tools` and `context`.